Reading and writing Conviso Platform data from an MCP (Model Context Protocol) client is the job of a plugin found in the Claude marketplace. Someone who wants a client both to look up Conviso records, such as projects or issues, and to make changes to them can add it through the "Add to Claude" link on its marketplace page. That plugin is the Conviso MCP Server, which offers read tools alongside write tools.